**Worked example: closing out a verification run**

Suppose a team has rewritten the `invoicing` module of a system called `billing` with the Code Modernization plugin for Claude Code, and `/code-modernization:modernize-verify billing invoicing` has not returned PROVEN. The names are invented for illustration; the steps are those the command gives Claude.

Claude first refreshes the report:

```
python3 "${CLAUDE_PLUGIN_ROOT}/scripts/build_report.py" billing
```

The report is a convenience. Had the script failed, or had `python3` been missing, Claude would say so in a single line and continue. It then names the next step for each reason behind the verdict.

1. **A suite failed because of the machine it ran on.** Claude points the team to a place where the tool works, either a terminal outside the sandbox or CI, and tells them to run `modernize-verify` again afterward.

2. **Fresh input F23 produced different old and new outputs, and the notes call this deviation intended.** Fresh inputs are ones invented during verification that development never used. Claude does not record the approval. A person adds `"approvedInputs": {"F23": "why"}` at the top of `fresh-cases.json`, with the actual reason in place of "why". One entry covers that input. The person could instead set `approvedDifference` in one case, or use the table in `BASELINE.md`.

3. **Fresh input F08 also differs, and nothing describes that difference as intended.** It is not a machine problem or an untested P0 rule either, so the module returns to the rewrite command: `/code-modernization:modernize-transform billing invoicing`. Had `billing` been a same-stack uplift, the command would have been `/code-modernization:modernize-uplift billing`.